**Getting runners ready for a new Agent Proxy CA**

Every runner should hold both the old and the new certificate authority (CA) by the time a Claude Code self-hosted Agent Proxy restarts on new CA files. To get there, install the new CA on each runner alongside the existing one, verify its fingerprint, and then replace running runners so they start with the pair. Expect sessions on those runners to be interrupted. This ordering, required for serving CA and interception CA replacements alike, is the "trust first" condition.